A streamed Claude API request may complete, fail with an error, or be aborted, and TypeScript code that waits on it has to cover each of those outcomes. Building that coverage by hand, with `.on()` listeners placed inside a `new Promise()`, is the approach to avoid. The Anthropic TypeScript SDK deals with all three kinds of state internally in one stream method, `finalMessage()`, which also returns the complete `Anthropic.Message`.

```typescript
// No new Promise() around stream.on(...) is needed
const reply = await stream.finalMessage();
console.log(reply.usage.output_tokens);
```